Players in a slow-paced chess coaching app study a position for about 25 minutes before asking the coach their next question. The developer turned on hands-off caching, yet nearly every question reprocesses the whole conversation.

The cause is the lifetime, or TTL. Automatic prompt caching on the Claude API, set through the top-level `cache_control` field, defaults to a 5-minute TTL, so the entry has expired by the next question. The same field accepts a longer one:

```json
"cache_control": {"type": "ephemeral", "ttl": "1h"}
```

The 1-hour TTL has a 2x write price and pays off for gaps of 5 to 60 minutes between request starts. On Claude Fable 5.2, Claude Fable 5.1 and their Mythos counterparts, a `max_tokens: 0` keep-alive request is usually cheaper.

The automatic breakpoint also takes one of the request's 4 breakpoint slots, which leaves three for explicit markers on content blocks.